**From search criteria to a finished shortlist**

Turning an open request for stock ideas into a delivered result takes five stages in Anthropic's financial-services repository. Criteria come first, followed by quantitative screens and then a thematic sweep, meaning research into who benefits from a theme. After those, every surviving idea is presented, and the output is handed over last. This sequence is the workflow of the idea-generation skill in anthropics/financial-services.